**On call this week for our self-hosted Claude Managed Agents server. Which HTTP errors point to what when environment variable credentials misbehave?**

Three codes cover the common cases. An environment variable credential gives the sandbox a placeholder, and the egress gateway (`cma-egress`) swaps in the real secret.

- **`400` from the server:** the request for the credential broke one of the server's own rules. The error names the offending field.
- **`403` from the egress gateway:** the agent's request went to a host that isn't in `egress.allowed_hostnames`.
- **`503` on every request, on Kubernetes:** the cluster's network is probably rewriting the pods' addresses, as kube-proxy's `--masquerade-all` option does. The gateway needs those addresses unchanged to tell sandboxes apart.

Treat the `503` explanation as the likely cause rather than a certainty.